**Q: I assume the Reply.io plugin for Claude handles contacts but leaves the inbox alone. Correct?**

No, it covers the inbox as well. Reply.io MCP for Claude lets you read inbox threads and reply to them from Claude. On the contact side, you can add and update both contacts and companies, enroll them in sequences, and mark them as replied or as opted out. For example, you could read a thread through Claude, answer it, and then mark that contact as replied, all through the plugin's connection to your Reply.io account.